**Four mistaken beliefs about the records Agent Skills leave behind**

Agent Skills are organized folders of instructions, scripts and resources that Claude uses through the API. Each belief below is wrong, and the correction follows it.

*"Zero Data Retention applies to everything we send, Skills included."*
Skills sit outside Zero Data Retention (ZDR) arrangements. What you upload as a Skill definition and the data produced when a Skill executes are both kept under Anthropic's standard data retention policy.

*"We can enable the Compliance API later and read the history then."*
The Compliance API's Activity Feed records only while the organization has the Compliance API on. A Skill created or deleted during an off period never enters the feed, and that record cannot be recovered. Setup has to come before any reliance on the trail. Once it is on, the feed captures creations and deletions of Skills and Skill versions, whether they come from the Claude Console, a CLI sign-in or a Developer API key.

*"Cloud platforms give us no way to audit Skills API requests."*
Two platforms use the cloud provider's logs for this, and you have to turn those logs on. For Claude Platform on AWS, enable AWS CloudTrail data events. For Claude Models on Google Cloud (Anthropic managed), enable Data Access logs in Cloud Audit Logs.

*"On Google Cloud, Data Access logs show every change."*
Actions performed in the Claude Console can be absent from those logs. To see them on Claude Models on Google Cloud (Anthropic managed), turn on the Compliance API and consult its Activity Feed alongside Cloud Audit Logs.